# On-call handoff: the Linked billing auth service

You are taking over the service that links customers for Linked billing (beta, Claude Platform OAuth), which bills Claude API requests to customers' Claude organizations. Two areas need background.

## Why there are two token files

Our federation rule has a blank audience. In that setup the two JWTs we send usually need different audiences, so we request one of each from the identity provider.

| Environment variable | JWT purpose | Audience |
| --- | --- | --- |
| `ANTHROPIC_IDENTITY_TOKEN_FILE` | Federation for the Claude API, read by the SDK and CLI | The rule's audience, `https://api.anthropic.com` for a blank rule |
| `CLIENT_ASSERTION_FILE` | Client assertion sent to `auth.claude.com` | The app's **Expected audience** from its **Client authentication** tab |

Merging them into one multi-audience token won't work as a shortcut, because the client assertion must carry exactly one audience.

## When a customer record has no connection ID

Suppose the logs show a code exchange timeout followed by a retry that returned `invalid_grant`. Check whether the customer is linked before doing anything else.

An unlinked customer restarts from the pushed authorization request. A linked customer means the response that we lost held the connection ID and OAuth tokens, and recovery depends on the scopes we requested.

Where the scope was only `billing:attribution`, send the customer back to approve that identical scope. The exchange then returns the same connection ID together with a new access token, which you store. Where `offline_access` (the scope that yields a refresh token) was requested too, use the procedure for linking a customer again, which means unlinking them and having them link once more.